Listing, creating, retrieving and deleting Claude Managed Agents sessions map to `sessions.list`, `sessions.create`, `sessions.retrieve` and `sessions.delete`; the create exercise involves an agent, an environment, resource mounts and a vault. These are exercises 1, 2, 4 and 7 of a seven-part sequence. Exercise 3 sends messages and outcomes, exercise 5 bridges the event stream, and exercise 6 confirms gated tool calls. The sequence makes up Anthropic's Deal Desk workshop.